**Q: What made Claude stand out to Zapier?**

Anthropic's Claude Enterprise case study says that Claude's artifacts, features and sophisticated reasoning capabilities set it apart for Zapier. Artifacts drew particular praise from Reid Robinson, Zapier's Lead Product Manager of AI, who said, "Artifacts were one of the first things I'd seen that could bring ideas to life so quickly and simply."

Artifacts are the Claude feature that Zapier's Design teams use to prototype rapidly while they interview customers, showing design concepts in real time. The case study also names a further factor as equally important to Zapier: Claude's integration with the Model Context Protocol (MCP), which connects it to the company's internal tools and data sources.